Mei maintains an invoicing tool with a Claude connector. Her storage helper copies file names such as "March invoice #12.pdf" straight into a link's query, attaches a `Content-Length` header, and adds a debugging field of her own.

All three habits break the rules for targets in Claude's file transfers (the experimental MCP extension `io.modelcontextprotocol/files`). A target is the object in her server's response that says where Claude sends or gets one file. In its URL, Mei must percent-encode spaces and other characters that a query can't contain, and leave out `#`. The target can hold no fields beyond those that the extension defines. Its `headers` field should list only the headers that her storage needs, with each name appearing once. Headers that Claude refuses include `Authorization`, `Cookie`, `Host`, `Content-Length`, `Date`, and `User-Agent`, so `Content-Length` has to go.